**Will my custom tool ask for approval before it runs?**

I added my own tool to a Claude Managed Agents agent with `BetaManagedAgentsCustomToolParams` in C#. The agent toolset already has a default permission policy, so I figured the custom tool would be gated too. Is it?

**Answer:** It isn't. In Managed Agents (beta), a custom tool runs without approval unless you set that tool's own `PermissionPolicy`. The policy you placed in `DefaultConfig` on `BetaManagedAgentsAgentToolset20260401Params` is the default for the agent toolset, and it doesn't put an approval step in front of your custom tool. If you want calls to the tool to be subject to approval, set `PermissionPolicy` on the `BetaManagedAgentsCustomToolParams` object itself, and do that for each custom tool that needs it.